Deployment pipelines at a solar-panel quoting company already prove who they are with tokens from the company's OIDC identity provider. The developer would like Claude Platform to accept that provider's word about which workload is calling.

The first piece is a federation issuer, part of Workload Identity Federation. Registering the OIDC provider through the Admin API creates a resource whose ID starts with `fdis_`, and it marks that provider as one whose tokens may assert workload identity for the organization. Which service account and scopes those tokens map to is a separate matter, handled by federation rules (`fdrl_...`).

The credential matters here. Federation-issuer endpoints require an access token with the `org:admin` scope, sent in the `authorization: Bearer` header. A Console Admin API key, a personal key or a service account key is not accepted on them.